**Q: I doubt I'll get through all eight steps of onboarding a client into TRES Finance in one sitting. If I walk away partway, how do I pick things up again?**

The `tres-onboarding` skill in the TRES Finance plugin for Claude Code allows for this. It expects that you may need to pause and come back, especially around Steps 6-7, where exported addresses are labeled offline before being imported as contacts. The skill tells Claude to keep track of which step was last completed. When you return, say something like "continue onboarding" or "where were we with onboarding [entity]?", using your client's name for the entity. Claude is then instructed to pick up from the next incomplete step.